# The life of a Claude Tag Bundle credential, stage by stage

Anthropic's beta organization API manages the credentials that a Claude Tag Bundle holds under `/v1/organizations/claude_tag/bundles/{bundle_id}/credentials`, with operations to list, create, get, update and delete them. A single credential passes through these stages.

**When it is added.** The credential's hosts and paths become reachable, with any HTTP method, for sessions that use the Bundle. Claude Tag attaches the credential to those requests. An Anthropic-hosted environment has exceptions: there, this applies neither to Claude's fetch tool nor to API requests and Git operations on GitHub.

**When it is changed.** An update uses `POST` on the credential's own path:

```
POST /v1/organizations/claude_tag/bundles/{bundle_id}/credentials/{credential_id}
```

The identifier stays the same afterward. Omitted fields keep their earlier values, and a single refused field means that nothing in the request is stored.

**When it is deleted.** The same path takes the `DELETE` method:

```
DELETE /v1/organizations/claude_tag/bundles/{bundle_id}/credentials/{credential_id}
```

This removes the credential along with the access to hosts that it gave.

**Within about a minute of deletion.** Claude Tag stops sending the credential.

**After deletion.** The deletion is permanent and cannot be undone. The secret has not been revoked at the service that it belongs to, because the delete call does not do that.